**Marking the last cacheable block automatically in the Claude API**

A request to the Claude API's token-counting endpoint, `POST /v1/messages/count_tokens`, can have its cache_control marker placed automatically. The marker lands on whichever cacheable block comes last in the request. This behavior comes from an optional body parameter that sits at the top level, alongside `messages` and `model`. It takes a CacheControlEphemeral value or null, and its name is `cache_control`.